A bootstrap server is an alternative way to deliver Claude Desktop configuration: the server supplies the settings rather than the MDM (device management) profile holding all of them. An organization that uses one still deploys a profile, but that profile carries only the bootstrap keys. The export and deployment steps do not change, so the administrator exports the bootstrap profile and pushes it through the MDM exactly as for a full-configuration profile.